**Q: I assume the competitor-research skill in the Marketing plugin only runs if I type its slash command. Correct?**

No. The competitive-brief skill in the Marketing plugin, from Anthropic's knowledge-work-plugins repository, has two kinds of trigger. One is the command, whose argument hint is `"<competitor or market segment>"`:

```
/competitive-brief <competitor or market segment>
```

The other is an ordinary request. Asking for a competitive analysis, competitor research or a market comparison also triggers the skill, without any command. Either route leads to the same work, which is researching competitors and generating a structured comparison of positioning, messaging, content strategy and market presence.